**Calling Delete a Memory with curl on Amazon Bedrock**

Delete a Memory, a beta endpoint of the Claude API on Amazon Bedrock, can be called with curl. The request goes to the host `bedrock.$AWS_REGION.amazonaws.com` and is authenticated with AWS SigV4 (AWS request signing). Shell variables supply the region, the store and memory IDs, and the credentials.

```bash
curl https://bedrock.$AWS_REGION.amazonaws.com/anthropic/v1/memory_stores/$MEMORY_STORE_ID/memories/$MEMORY_ID \
    -X DELETE \
    -H 'anthropic-version: 2026-10-21' \
    -H 'anthropic-beta: managed-agents-2026-04-01' \
    --aws-sigv4 "aws:amz:$AWS_REGION:bedrock" \
    --user "$AWS_ACCESS_KEY_ID:$AWS_SECRET_ACCESS_KEY" \
    -H "x-amz-security-token: $AWS_SESSION_TOKEN"
```